**The `ce-plugins-2026-09-01` beta header**

`anthropic-beta: ce-plugins-2026-09-01` is a header that the Claude API's Delete Plugin endpoint (`DELETE /v1/organizations/plugins/{plugin_id}`) accepts but does not require. Leaving it out has one condition: a request without this beta header must send `anthropic-version`. Delete Plugin is part of the Plugins API, which only Claude Enterprise organizations can use, and it permanently deletes a Plugin with all of its versions.